**What does the hands-on exercise in "Tying it all together" involve, and what do I end up with?**

The exercise is called "End-to-end 4D workflow," and it belongs to Claude Academy's AI Fluency for K-12 Educators course. By that point you have practiced Delegation, Description, Discernment, and Diligence one at a time, and now you combine them on a real task from your own work. It has three parts. Part I is choosing your task, Part II is running the full workflow with AI, and Part III is a debrief. You should finish with two things: a completed, usable output that you own, and a record of how you got there.